Halfway through a review session, Dmitri decides Claude Code shouldn't run shell commands and adds a deny rule written `Bash`. A minute later he asks Claude to listen to a WebSocket feed and sees:

```
Permission to use Monitor has been denied: it runs code as Bash does, and a rule denies Bash.
```

Monitor is the tool that watches sources in the background, and a deny rule written `Bash` or `Bash(*)` covers its WebSocket watches. Timing determines the symptom. When the rule is added during a session, in Claude Code v2.1.319 or later, Claude's next `Monitor` call is refused with that message. When the rule is already in place at session start, Claude doesn't have the Monitor tool and can't begin the watch.

Dmitri can restore watches by narrowing the rule to specific commands, such as `Bash(rm *)`.